**Isn't Celigo's integrator.io only meant for fixed, rule-based automations? I assumed AI agents weren't part of the picture.**

Celigo's own description says otherwise. In its Claude marketplace listing, Celigo calls integrator.io "an intelligent automation platform built for limitless scale and mission critical use cases, from deterministic to fully agentic." Deterministic automations, the fixed kind you have in mind, are one end of the range the company claims, and fully agentic use cases are the other end. The statements about limitless scale and mission-critical work are Celigo's characterization of its product. The Celigo connector for Claude also has a tool named list_ai_agents and another named list_guardrails.